# How to migrate beta user profile code to Anthropic PHP SDK 1.18.0

Version 1.18.0 of the Anthropic PHP SDK (`anthropic-sdk-php`), released 2026-12-07, reshaped the beta user profiles resource. These steps bring older code in line with it.

1. **Learn the new baseline.** The beta resource stopped sending a beta value by default. Its fields became those of the generally available resource plus `policy_attestations`, and its enrollment URL method stayed.

2. **Remove old beta values.** Passing `user-profiles-2026-08-18` or `user-profiles-2026-09-04` still returned the matching older format, but the 1.18.0 types did not describe that format.

3. **Rename the removed fields.** Read `programs` where the code read `trust_grants`, whose type was also removed. Use `external_user_details.reference_id` in place of `external_id`, and `external_user_details.onboarded_at` in place of `external_user_onboarded_at`.

4. **Adopt the additions you need.** Besides `programs` and `policy_attestations`, the release added `enforcement_status`, `enforcement_actions`, a filter on enforcement status when listing profiles, and three eligibility list methods: list, retrieve and download.

5. **Opt in for attestations.** Any call that reads or writes `policy_attestations` has to pass the beta value `platform-efs-attestation-2026-11-05`. Each attestation value is an object; sending null withdraws it.

6. **Leave the eligibility list calls alone.** Those methods send `platform-efs-attestation-2026-11-05` on their own, so the caller does not need to add it.

After the migration, a plain profile call needs no beta value, and a call involving attestations needs the attestation value added explicitly.